A product manager at a software company hears that a colleague in engineering may be put forward for intensive AI training run by Anthropic. He does not write code for a living and asks whether there is a place for someone like him.

The training is Claude Frontier Academy, where organizations nominate their strongest people to build hands-on skills with Claude. It starts with Anthropic's enterprise customers and partners, and Anthropic says it will grow to serve more roles over time. The first program, the Frontier Deployed Engineer Residency, is for hands-on software engineers with strong fundamentals, a record of building with LLMs, and experience helping others adopt AI, so it fits his colleague and does not describe his role. Anthropic lists 2027 for additional programs to be announced, which is when he could check whether one suits a product manager.